`events.send` should carry all pending confirmations in one call when several tools block a Claude Managed Agents session at once. A second, racing send can be rejected with this error:

```
400 no non-archived thread is waiting on tool_use_id
```

The controller in the assistant-ui × Claude Managed Agents quickstart debounces approval clicks into a batch for exactly this reason. A client that hits the 400 should refetch the latest `requires_action` stop reason and answer only the ids still listed there.